A help desk vendor picked its Claude model by trying several at default settings and reading the replies. Now it wants evidence on whether a cheaper setup would do. Measuring a Claude workload starts with two steps.

First, pull a few tasks from production logs, weighted like real traffic, and write an outcome check for each one. Tests passing, a ticket closed, or a correct row count are typical checks; here a closed ticket fits. Record cost per task beside the score.

Second, baseline the model tiers, for example Claude Haiku 5.5, Claude Sonnet 5.5 and Claude Opus 5.5, across effort levels and not only at the default. Plot score against spend.

The resulting curve sets the bar for anything more elaborate. A multimodel configuration, in which two models share the work, must beat the single model's whole curve.